The internal wiki for a car-repair booking assistant has a single link labeled "Sonnet 5 system doc," and it keeps disappointing people. A designer clicked it hoping to see the instructions behind the claude.ai chat and found safety material. The developer who maintains the wiki had assumed that two similar names meant one document.

Anthropic publishes two separate documents for Claude Sonnet 5, and the wiki needs a link to each:

- The system prompt page, https://platform.claude.com/docs/en/release-notes/system-prompts/claude-sonnet-5, gives the system prompt that Claude Sonnet 5 uses on claude.ai and the Claude apps.
- The system card, https://www.anthropic.com/claude-sonnet-5-system-card, covers safety evaluations and deployment decisions for Claude Sonnet 5.

The designer's question belongs to the first, which sits in the Claude Platform release notes. Teammates asking how the model was evaluated for safety or what was decided about deploying it need the second, on anthropic.com.